**Creating the new bucket for an EFS storage move**

A separate CloudFormation stack, or a separate Terraform folder, is the required starting point when you move workspaces on Enterprise Frontier Safeguards (EFS, in beta) to a new customer-owned Amazon S3 bucket. Create and connect the new bucket that way before you change any workspace. The existing stack must stay as it is. If you update it to point at the new bucket, Anthropic loses access to the old bucket while that bucket still holds your data.